**An oversized tree at a Claude Code render site**

When the tree that mods draw at a render site, such as `Pane`, goes over a size limit, the cure is smaller trees from the `ui.render` hooks drawing at that site. More than one mod may be involved: if the transcript line begins with `hooks`, inspect the tree of every loaded mod that has a hook for the site. From Claude Code v2.1.307, the problem is reported as `ui.render (<site>) refused:`, or in the debug log as `ui.render (<site>): the chain settled on a tree that does not validate`.